**`attachments` and `meta` on a results row**

`attachments` and `meta` are optional per-row keys in `results.jsonl`, the per-case results file of the `/claude-api hillclimb` workflow for improving a Claude-powered app against a fixed eval. `attachments` is a list of `{kind: "image"|"file"|"url", ref, alt?}` objects that the report shows alongside the prompt; `alt` can be left out. `meta` is an arbitrary dict whose contents are surfaced in the transcript header. A row is valid without either key.